As a patient moves through a veterinary clinic's booking chat on Claude Fable 5.1, the app pushes and pops entries in its `tools` array: a payment tool appears, a slot-search tool vanishes. On the Claude API, each such edit is the preserved-thinking break `tool_set_changed`, because replayed `thinking` blocks verify only against an unchanged prefix.

Declaring the full set at the start is the first fix. Beyond that, changes are append-only. A late tool is appended with `defer_loading: true`, which is safe only while the tool is unreferenced, and announced by a `tool_addition` in an appended `role: "system"` message. A regular tool is never appended.

To withdraw slot search, the app sends a `tool_removal` block and leaves the definition in the array. If the model still calls it, the app returns an ordinary "not available" error. Some models, such as Claude Sonnet 5, do not accept these mid-conversation messages or blocks.